**How to Set Up Kotlin Code Intelligence in Claude Code**

This procedure prepares Claude Code to work with kotlin-lsp, a plugin from Anthropic's claude-plugins-official repository on GitHub. The plugin brings a Kotlin language server to Claude Code for code intelligence, refactoring, and analysis.

**Step 1: Decide that you trust it.** The repository asks users to make sure they trust a plugin before installing, updating, or using it. Anthropic states there that it does not control what MCP servers, files, or other software are included in plugins, and that it cannot verify that they will work as intended or that they won't change.

**Step 2: Install the Kotlin LSP CLI.** The plugin's installation instructions consist of installing this command-line program with `brew`:

```bash
brew install JetBrains/utils/kotlin-lsp
```

**Step 3: Check your `PATH`.** `PATH` is the list of directories searched when a command is run. The `kotlin-lsp` executable must be found there.

**Step 4: Enable the plugin.** Installing the CLI meets only one of the two conditions. The kotlin-lsp plugin must also be enabled in Claude Code.

**Step 5: Work in Kotlin files.** Once the plugin is enabled and `kotlin-lsp` is on your `PATH`, Claude Code can use go-to-definition, find references, hover information, and diagnostics in Kotlin files.

For details about the language server itself, the plugin's documentation links to the Kotlin LSP project at https://github.com/Kotlin/kotlin-lsp.